**I'm new to this. I installed the Claude Enterprise MCP tunnel chart on our Kubernetes cluster and I have pod listings and log output in front of me, but what does "healthy" actually look like?**

Three things should all be true. Every gateway pod reads `2/2` in the `READY` column. The tunnel client's log has `relay authenticated` lines, and those lines name your routes (a route name is the first part of a connector's hostname, such as `docs`). Finally, the log contains no `at capacity` line. These commands show all three:

```bash
kubectl -n mcp-tunnel get pods -l app.kubernetes.io/component=gateway
kubectl -n mcp-tunnel logs -l app.kubernetes.io/component=gateway -c tunnel-client --prefix --tail=-1 |
  grep -E "relay authenticated|at capacity"
```

Output that differs on any of the three points calls for troubleshooting.